**Preventing garbled text in editor terminals running Claude Code**

Garbled text in an editor's integrated terminal was the problem behind a change in Claude Code 2.1.157, released May 29, 2026. The remedy was turning off GPU acceleration for the terminal, and the change covered three editors: Cursor, Windsurf, and VS Code. Claude Code applied it when the user ran the slash command `/terminal-setup`.